`onUserLeave` and `onSessionLeave` handle cleanup in the delegate of the Zoom plugin's Windows Video SDK rendering example. The first receives a list of users and calls `UnsubscribeFromUser` for every one of them. The second takes no arguments and calls `UnsubscribeAll()`, which clears all video subscriptions. Both act through `m_videoManager`, the delegate's `VideoCanvasManager`.

```cpp
void onUserLeave(IZoomVideoSDKUserHelper* helper,
                 IVideoSDKVector<IZoomVideoSDKUser*>* userList) override {
    for (int i = 0; i < userList->GetCount(); i++) {
        m_videoManager->UnsubscribeFromUser(userList->GetItem(i));
    }
}

void onSessionLeave() override {
    m_videoManager->UnsubscribeAll();
}
```